A Model Context Protocol (MCP) proposal, or SEP, can enter the review queue at any time of year, but its scheduled pre-review or formal review falls between 6 months and 2.5 months before a specification release. The later boundary is soft freeze. This timing holds whether the SEP is Standards Track, Extensions Track, Process or Informational. SEP-3398 (Release Cycle Updates, accepted 2026-10-14) establishes the period as the Core Maintainer review window.